The plugin-structure skill's `component-patterns.md` reference, part of the plugin-dev plugin in anthropics/claude-plugins-official, gives three naming recommendations for Claude Code plugin components. Naming should be consistent, with each file name matching the component's purpose. Names should be descriptive and indicate what the component does. Abbreviations should be avoided in favor of full words for clarity. Agent files shown in the same reference, such as `code-reviewer.md` and `documentation-writer.md`, use full words that state the agent's role.